Server-Sent Events (SSE), caching and context retention are three characteristics that the HTTP service of a Claude support chatbot could have. SSE streams responses from server to client in real time. Caching can improve response times and reduce unnecessary API calls. Context retention maintains a conversation's context when a user navigates away and returns. All three are suggested for the service produced by the API wrapper, the simple layer that turns the chatbot's code into something reachable over HTTP.